No `Mcp-Session-Id` header, no specification text on session lifecycle, and no description of session-scoped behavior: that is the shape of a sessionless Model Context Protocol (MCP), where no layer has a session concept. The proposal responsible for these removals is SEP-2567, "Sessionless MCP via Explicit State Handles", created on 2026-03-11 and now in Final status. Protocol changes made after finalization are not reflected in the SEP itself, so implementers should consult the current specification and its changelog for binding requirements.